`devexpress-winforms-charts` is the charting skill in DevExpress's Dx Winforms plugin in the Claude marketplace. It deals with the DevExpress WinForms Chart Control, `DevExpress.XtraCharts.ChartControl`, which is used for 2D and 3D data visualization. The skill covers the control's element hierarchy, made up of `ChartControl`, `Diagram`, `Series` and `SeriesView`, and it covers data binding.